Ranking, comparing, trending and reporting paid social results across several platforms is the job of one cross-platform skill in the Windsor.ai for Social Ads plugin for Claude. Working through Windsor.ai, it draws on figures such as spend, reach, impressions, frequency, clicks and click-through rate (CTR) from Snapchat Ads, Pinterest Ads, LinkedIn Ads, TikTok Ads and Meta Ads. Its name is social-ads-insights.